A firm that wants a first draft of an AI usage policy can have one built from published model policies: ABA, state bars, ILTA, CLOC, NIST, the EU AI Act and peer policies. The text is adapted to the team's practice profile, yet it still goes to an attorney for review and is not a finished policy. The AI Governance Plugin (`ai-governance-legal`) in Anthropic's claude-for-legal GitHub repository offers this through its `policy-starter` command:

```
/ai-governance-legal:policy-starter
```